**Q: I'm browsing Anthropic's knowledge-work-plugins repo. Is there anything in it for putting Zoom calls inside a React Native app?**

Yes. The partner-built Zoom plugin in the GitHub repository anthropics/knowledge-work-plugins contains a skill named `zoom-meeting-sdk-react-native`. The plugin as a whole is a Claude plugin for planning, building and debugging Zoom integrations, and this skill is the part meant for embedding Zoom meetings in React Native iOS/Android apps with the package `@zoom/meetingsdk-react-native`.

Its description names four areas: JWT auth, the flows for joining and starting a meeting, platform setup, and troubleshooting of the native bridge, which is the layer between the JS wrapper and the iOS/Android SDKs. The skill file is at `partner-built/zoom-plugin/skills/meeting-sdk/react-native/SKILL.md`.